Rahul inherited a video script service built on the Claude API. Reading the logs for a user who typed "Python functions", he found two exchanges with Claude and wondered whether the first one, whose reply was a single word, was a bug.

The service is a routing workflow, which categorizes a request before handling it, and both exchanges are intended. In the first, the server sends a categorization prompt as a user message, asking Claude to place the topic in one of the listed genres: Educational, Entertainment, Comedy, Personal vlog, Reviews or Storytelling. For "Python functions", the assistant message that comes back is "Educational".

The server uses that word to select the educational prompt template. In the second exchange it sends Claude the educational prompt about Python functions, and Claude's reply is the actual script for the video.